**Keeping a new competitor deck consistent with the previous one**

To get a fresh sales deck whose slide structure and tone follow what your team produced last quarter, give Claude Cowork the earlier version to work from. Place the previous comparison deck among the competitor materials and positioning doc in the folder Claude reads, known as the working folder and shared with Claude through the Claude desktop app. The old deck then acts as the template for the new one.